After a reorganization at a logistics company, Devon tried to take a dozen dispatchers out of a group in one request, and the request failed. His notes now say "nothing changed, redo all twelve."

That note may be wrong. The Claude Compliance API records this case in its activity feed as `group_member_removal_failed`, which means a request to remove members from a group did not succeed. The failure is not all-or-nothing: some of the requested members may have been removed before the request failed. Devon should check who is actually still in the group instead of assuming all twelve remain.

He can list these failures with the activities endpoint:

```http
GET /v1/compliance/activities?activity_types[]=group_member_removal_failed
```

A page can hold fewer than `limit` activities while `has_more` is `true`, so he keeps paging until `has_more` is `false`.